During a demo of a warehouse label-checking agent, someone restarts the agent server to apply a change. Every agent and past session is gone afterward, and the developer suspects a bug.

This is expected when `cma-server` runs without a database. `cma-server` is the server in self-hosted Claude Managed Agents, the option where you host the service yourself. It serves the API, runs the agent loop, calls your inference provider whenever the agent needs the model, and stores agents, sessions, and each session's history. With no database, it keeps that data in memory, and a restart erases it.

The fix is to give the server a database, which must be PostgreSQL 16 or later. An older PostgreSQL instance left over from another warehouse system does not meet that requirement. Memory-only operation suits only cases where losing the data at restart is acceptable.